`memory_sync_deletions="log_only"` turns store deletions into a dry run on a Python `EnvironmentWorker` for self-hosted Claude Managed Agents (beta). The worker performs the checks of the default enabled mode, which deletes a memory once a later sync confirms the local file is still gone, yet it only logs what it would have deleted. Go's equivalent is `environments.MemorySyncDeletionsLogOnly`.

```python
worker = EnvironmentWorker(
    client,
    environment_id=environment_id,
    environment_key=environment_key,
    workdir="/workspace",
    memory_sync_deletions="log_only",
)
```